The general counsel, the head of marketing and the support director at a software firm share a lunch table and the same assignment: each must suggest what an AI trial could do for their team. Anthropic's Enterprise AI Transformation Guide describes pilot use cases for all three. Legal departments, it says, automate contract review, draft standard documents, and synthesize research from multiple sources. Marketing organizations use AI for content creation, campaign optimization, and cross-channel performance analysis. Customer support teams deploy intelligent chatbots while building AI-enhanced product features. Because the guide also cautions against trying to transform everything simultaneously, the three would do well to compare their current pain points and potential for sustained improvement, then put forward the uses where AI can deliver meaningful improvement instead of launching every item on the lists at once.